**My loop appends every Claude response to `messages`, no exceptions. The API never complains, so is there any reason to filter once I add async tools?**

There's one: empty responses. With async tools on the Claude API, Claude can end its turn while a custom tool call that you answered with `"status": "running"` is still in progress. That response can be empty, meaning its `content` has no blocks. A loop that stores everything needs a check for this case and should leave the empty response out of `messages`.

The lack of an error doesn't tell you much here. The API accepts an empty response followed by the late result, which is the `tool_result` block carrying the job's output. Claude might then call `wait`, the wait tool, and not report the result.